# Questions about the OIDC fields in Claude Desktop's gateway configuration

Claude Desktop's third-party inference configuration has a group of fields named **Gateway SSO IdP (OIDC)**, which describes the identity provider used for single sign-on to an LLM gateway. These answers cover Microsoft Entra ID with browser sign-in.

**Where is the group?**
Open **Developer > Configure Third-Party Inference…**. In the **Connection** section, set **Inference provider** to **Gateway** and **Credential kind** to **Interactive sign-in**, then fill in the group.

**What goes in Client ID?**
Enter the Application (client) ID from the overview page of the Entra application that you registered for Claude Desktop.

**What goes in Issuer URL?**
Enter `https://login.microsoftonline.com/YOUR_TENANT_ID/v2.0`, where `YOUR_TENANT_ID` is the Directory (tenant) ID. A tenant in GCC High or DoD uses `login.microsoftonline.us` as the host instead.

**Do Scopes and Redirect port need values?**
Both stay empty for Entra ID. An empty **Scopes** field selects the default, and Claude Desktop picks a free local port when the user signs in.

**How does Issuer URL relate to the gateway's settings?**
A token names its issuer in the `iss` claim. By default Claude Desktop sends the gateway an ID token, and that token's `iss` is the value entered as **Issuer URL**. A LiteLLM gateway's `JWT_ISSUER` setting must match the `iss` claim of the token it receives, so with the default token the two settings hold the same string:

```yaml
environment_variables:
  JWT_ISSUER: https://login.microsoftonline.com/YOUR_TENANT_ID/v2.0
```

This fragment shows only the issuer line; the full LiteLLM configuration also needs `JWT_PUBLIC_KEY_URL`, the required `JWT_AUDIENCE`, and the `general_settings` block.

**Why did a browser window open during testing?**
Clicking **Test connection** can open the browser so that you can complete the sign-in.